Organization resources and Managed Agents resources need different Claude API credentials, yet a single Terraform configuration can hold both if the workspace exists beforehand. Every organization resource and data source is pointed at an extra provider block with `provider = anthropic.admin`. For the beta `anthropics/anthropic` provider, that extra block carries `organization_id`, the name of an organization-level profile such as `admin`, and `alias = "admin"`:

```hcl
provider "anthropic" {
  alias           = "admin"
  organization_id = var.organization_id # a declared string variable
  profile         = "admin"
}
```